**Q: I used to comment `@claude review` once and Claude would re-review every push on that PR. Now it reviews once and goes quiet. Did I misremember?**

You remembered correctly, but the behavior changed. Before a July 2026 update, commenting `@claude review` subscribed the pull request to push-triggered reviews from Code Review, Claude's managed review service for GitHub. The plain command now starts a single review without subscribing. If you relied on the old behavior, post this top-level comment instead:

```text
@claude review always
```

That command starts a review and subscribes the pull request, so subsequent pushes start reviews. Pull requests from forks are an exception and need `@claude review` for each review.